Tomás, a technical writer at a software consultancy, is drafting notes for colleagues who will read data returned about Claude conversations. One type name puzzles him. It contains the word "list", so his first draft describes it as the whole collection of messages in a chat, and he wants to confirm that before circulating it.

The draft needs correcting. In the Claude Compliance API's Messages reference, the type is `MessageListResponse`, and it is defined as "A single message in a chat conversation." The object stands for one message, despite what its name might suggest.

It is documented alongside the "Get chat messages" endpoint, `GET /v1/compliance/apps/chats/{claude_chat_id}/messages`, which retrieves message history and file metadata for a specific chat. Tomás rewrites his note to say that one `MessageListResponse` object describes one message within a conversation, and that his colleagues should name their variables and types with that meaning in mind.